`CMA_MAIL__PASSWORD` is read from the environment of a self-hosted Claude Managed Agents server and supplies the SMTP password. Docker Compose deployments set it in `.env`. Kubernetes deployments store it in the `cma-server-keys` Secret, or in the Secret that `server.secretName` names if that value is set. A values file with `earlierNames: true` calls for the earlier object names. For an SMTP server that needs no sign-in, remove `username` from the `mail` settings and leave the password unset.